# Reviewing Claude Code's work in two passes

After Claude Code finishes a task in a codebase, it often reports back with a short summary. A few sentences of description can sit on top of many changed files, some with small edits and some with major ones. The session that wrote the code and explained it is often not the highest-quality judge of that code. For this reason, good practice is to check a change twice before keeping it: once with your own eyes, and once with Claude working from a clean context, meaning a context that holds none of the original session's history.

**The human pass.** A diff is the before-and-after of a change, showing the lines removed and the lines added, file by file. In Claude Code, the `/diff` command opens an interactive viewer of your uncommitted changes in that form. The same viewer can also show what each of Claude's turns changed.

**The Claude pass.** The `/code-review` command supplies a second reviewer before you commit. It examines the change without anything the session read or decided along the way and reports what it finds. It makes no edits unless you ask for them.

```
/diff
/code-review
```

**How much review a change needs.** The effort should match the change. A simple one-line edit often needs a quick glance at the diff and nothing else. Both passes are called for when a change is bigger than you can hold in your head, when it touches something sensitive or does something destructive, and before you hand the work to a teammate.